**Comparison: three ways Beauty Salon CRM by MakeBox deals with clients who are not in the chair**

Beauty Salon CRM by MakeBox, listed among the Claude marketplace plugins, is made for hair, nail, lash and barber salons that manage their CRM, or client record system, through chat. Its listed tasks include viewing the day by stylist, finding free times, booking and moving visits, asking for honest reviews and planning posts. Two further tasks concern absent clients: following up missed visits and writing to clients who are due. Three components touch on these.

The salon-no-shows component starts from a visit that was missed. It produces a list of the clients who missed theirs, records who came and who did not, and writes a friendly message that offers a new time. It also looks one day ahead by confirming tomorrow's visits.

By contrast, bring-clients-back starts from the time since a client's last visit. It looks for two groups: clients whose next visit is due, and clients who have been away for a long time. Each person gets a short message, and approval is required before any of these messages is sent.

The third component, salon-front-desk, is wider than either of the others. As a front desk manager for a hair, nail, lash or barber salon, it covers both missed visits and clients who are due. Its duties also extend to bookings and free times, reviews, offers and posts, and the first days of working with a new salon.